Claude Cowork tasks that run in the cloud support a common set of features on desktop, web, and mobile. On all three, a user can start, steer, and review tasks, resume a conversation from another device, use connectors, use skills and plugins, preview files Claude creates, and work with scheduled tasks and projects. A task that stayed on the user's computer is different: it shows a banner saying it runs only there, and the user keeps working on it in Claude Desktop.